**Three Union Types Compared: Session Resources in the Claude API Beta**

The Claude API's beta Sessions Resources API, which manages the resources of a session, defines three union types. A union type is one whose value is any one of a fixed set of alternatives. The three have different names and roles.

| Type | What it stands for |
|---|---|
| `BetaManagedAgentsSessionResource` | A session resource |
| `ResourceRetrieveResponse` | "The requested session resource." |
| `ResourceUpdateResponse` | "The updated session resource." |

Their alternatives are identical. Each of the three is one of these resource types:

- `BetaManagedAgentsGitHubRepositoryResource`, for a GitHub repository
- `BetaManagedAgentsFileResource`, for a file
- `BetaManagedAgentsMemoryStoreResource`, for a memory store

Written out, the two response types read as follows:

```
ResourceRetrieveResponse = BetaManagedAgentsGitHubRepositoryResource or BetaManagedAgentsFileResource or BetaManagedAgentsMemoryStoreResource

ResourceUpdateResponse = BetaManagedAgentsGitHubRepositoryResource or BetaManagedAgentsFileResource or BetaManagedAgentsMemoryStoreResource
```

The right-hand side of both definitions matches the definition of `BetaManagedAgentsSessionResource`. What distinguishes the two responses is their meaning. `ResourceRetrieveResponse` holds the resource that was asked for, and `ResourceUpdateResponse` holds the resource that was updated.

Updating is done through the endpoint named Update Session Resource. Its method is POST, and its path names both the session, through `{session_id}`, and the individual resource, through `{resource_id}`:

```
POST /v1/sessions/{session_id}/resources/{resource_id}
```

Code that reads either response type has the same three cases to consider: a GitHub repository resource, a file resource and a memory store resource.